**Q: I'm new to administering Claude for our agency. What exactly is a "seat tier"? Can I put someone on two of them?**

In Claude for government, a seat tier is a bundle of two things: which Claude models a user may access, and how much that user may spend in a given period. It is the unit an organization owner uses to set both model access and spending for a person.

You can't put someone on two. Every user sits on exactly one seat tier, or is unassigned and sits on none. If a person needs a different set of models or a different spending allowance, they need to be on a tier that provides that combination.